`toolSearchEnabled` set to `false` turns off more than MCP tool search when the Claude Desktop on 3P base URL is at Amazon's own host (Amazon Bedrock, Amazon Bedrock Mantle) or Google's own host (Google Cloud's Agent Platform). It also turns off Claude Code's experimental beta features, apart from the provider's Auto mode review. With these URLs, tool search and the beta features are on by default from Claude Desktop 19.56994.0.